Staff at an insurance broker already query a private quoting server from claude.ai. The connection runs through a Claude Enterprise MCP tunnel, which makes a private Model Context Protocol (MCP) server available as a custom connector. A backend developer is now building an automated renewal service and assumes that her code can reach the quoting tools over the tunnel that her colleagues use.

She needs a second tunnel. The one configured in Claude Enterprise exists to serve members working in claude.ai. Calling the server from the Messages API, or from Claude Managed Agents, requires a separate MCP tunnel on Claude Platform. The broker ends up with two: the Claude Enterprise tunnel stays in place for the staff connector, and the developer sets up an MCP tunnel on Claude Platform for her renewal service.